# Code review: an auto-approving permission hook for Claude Code

A teammate drafted a Claude Code `PermissionRequest` hook, a shell command that runs when Claude Code is about to ask for permission. The goal was to approve `ExitPlanMode`, the tool Claude calls to proceed after presenting a plan, and then work with fewer prompts. The draft had an empty matcher, returned only `behavior: "allow"`, and set the mode to `bypassPermissions`.

**Matcher: must change.** An empty matcher, like `.*`, auto-approves all tool permission prompts, including shell commands and file writes. Keep it as narrow as possible; here that is `ExitPlanMode`.

**Decision: incomplete.** Writing a JSON decision to stdout is correct, since an exit code can't auto-approve. `ExitPlanMode` requires user interaction, though, so Claude Code ignores an allow that lacks `updatedInput` and still prompts.

**Mode: conditional.** A `setMode` entry for `bypassPermissions` applies only when the session started with bypass mode available, through `--dangerously-skip-permissions`, `--permission-mode bypassPermissions`, `--allow-dangerously-skip-permissions`, or `permissions.defaultMode: "bypassPermissions"` in user, `--settings`, or managed settings. It has no effect when `permissions.disableBypassPermissionsMode` disables bypass mode or when the session started in restricted mode. Claude Code never saves it as `defaultMode`.

**Revised version**, which switches a terminal session to `acceptEdits`:

```json
{
  "hooks": {
    "PermissionRequest": [
      {
        "matcher": "ExitPlanMode",
        "hooks": [
          {
            "type": "command",
            "command": "jq -c '{hookSpecificOutput: {hookEventName: \"PermissionRequest\", decision: {behavior: \"allow\", updatedInput: .tool_input, updatedPermissions: [{type: \"setMode\", mode: \"acceptEdits\", destination: \"session\"}]}}}'"
          }
        ]
      }
    ]
  }
}
```

The `setMode` entry sits in the `updatedPermissions` array, and `destination: "session"` applies the mode without saving it to a settings file.